**The `npm` plugin source**

`npm` is one of the plugin source types for an entry in a Claude Code `marketplace.json`. Its fields are `package`, `version`, and `registry`, and it points to either an npm registry package or a tarball link. Claude Code fetches the package with your npm client and unpacks it without running install scripts.

```json
"source": { "source": "npm", "package": "<package>", "version": "<version>" }
```